Cancelling a Claude Managed Agents session partway through a rubric-graded loop (an outcome, begun with `user.define_outcome`) leaves a mark on the evaluation. Provided the session is not paused at its budget, in which case the platform accepts the interrupt and ignores it, a `user.interrupt` stops the agent and also records the cut-off. A client watching the events finds it as `span.outcome_evaluation_end.result: "interrupted"`.